**Configure Third-Party Inference…** is the item in the **Developer** menu of Claude Desktop that opens the in-app configuration window. An IT administrator who deploys Claude Desktop on 3P (third-party inference) with Amazon Bedrock opens this window on an evaluation device. In its **Connection** section, the administrator sets **Inference provider** to **Bedrock**, then fills in the connection fields in the **Bedrock credentials** card with the values for the authentication approach the organization chose.